The admin for a museum audio-guide script tool wants Anthropic to encrypt the tool's data with a key from the museum's own Google Cloud KMS. The organization has access to the feature, but he doesn't know the order of steps or where the setting lives.

He is setting up a customer-managed key (CMEK) on Claude Platform, and as an Organization Admin he can do it like this:

1. Create the key in the key management service and register it with Anthropic, following the guide for AWS KMS, Google Cloud KMS, or Azure Key Vault.
2. Open the Data retention page in the Claude Console at https://platform.claude.com/data-controls/retention.
3. Select the workspace at the top of the page.
4. Choose the key under **Encryption key** and save.

He repeats steps 2 to 4 for every workspace that will use the key. Attaching can't be reversed, so he checks the selected workspace before saving.